Late in long overnight runs, an agent that ports a hospital-cafeteria ordering system to a new framework loses the thread. It runs on Claude Fable 5, reads screenshots of the old interface, and hunts for details across a huge codebase. The manager will not approve a higher per-token price.

Claude Fable 5.1 succeeded Claude Fable 5 in the same tier at the same per-token price, $10 input and $50 output per million tokens. It is stronger at long-running agentic coding, vision and long-context retrieval, the three things this job leans on. It also improved in multistep research, computer use, and knowledge work with documents, spreadsheets and slides.

Switching to `claude-fable-5-1` involves three breaking API changes, covering forced tool use, model-bound thinking blocks and edited history. For new work, `claude-fable-5-2` is preferred and costs less.